**My old notes say auto mode behind the Claude apps gateway needs an environment variable pushed through policy. Is that still true?**

Those notes describe Claude Code versions before v2.1.207. On those versions, auto mode on Claude apps gateway sessions required this setting, which administrators could deliver through the managed policy `env` block:

```bash
CLAUDE_CODE_ENABLE_AUTO_MODE=1
```

From v2.1.207 on, that requirement no longer applies. Auto mode is available on gateway sessions for supported models, and some of those models need particular Claude Code versions on the developer machine. Auto mode's server-side checks are available too, because the gateway forwards what the upstream provider needs to check actions in auto mode.